Judging an upgrade by what each finished task costs avoids a distortion that token counting builds in. A team comparing Claude Sonnet 4.6 with a more recent model per token would see the newer one look costlier by construction, because identical text is not the same number of tokens across that boundary. The gap is about 30% more tokens, and it applies to Claude 4.7 and later models. Compare them with older models on cost per solved task.